To chart how long each stage takes, a developer of a real-estate listing auditor pairs the first "stage started" event with the first "stage ended" event, the second with the second, and so on. It works now, but it depends on stages never overlapping.

Dynamic workflow runs in Claude Managed Agents (beta), the many-piece jobs an agent launches in a multiagent session, provide an explicit link. `workflow_run.phase_ended` carries `workflow_run_id`, `workflow_run_phase_id` and `phase_started_id`. The last of these matches a phase's end to its start, which `workflow_run.phase_started` reported.

Today phases run one at a time, in the order of the `phases` list from `workflow_run.created`, each at most once. The API doesn't promise that behaviour. The chart code therefore pairs ends with starts by `phase_started_id` instead of position, and accepts more than one open phase at a time.